**Can the agent skim transcripts to pick good quotes for the page?**

*So I was hoping the session driving my Claude API eval hillclimb could browse a few transcripts and pull out lines that illustrate each round on our extra results page. Seems harmless?*

That isn't allowed, because the session that proposes hillclimb changes reads no transcripts itself. This is the reason an extra results page, one built beyond `report.html`, is generated by a script. Quotes are limited accordingly: the page may quote a transcript line only where `change.md`, the file describing a round's change, already quotes it. If a line you want isn't in `change.md`, link to the trace file. Test-split transcripts are never quoted or embedded; they appear as links only.